A read-only or sandboxed shell command can be held for review and then blocked in Claude Code, starting with version 2.1.281. This happens under one condition, namely that the classifier review is running server-side. In that case these commands wait for the review to finish along with other commands, and a flag from the review stops them. The feature whose behavior changed is Claude Code's auto mode.